**Where in Google Admin do I add Claude for SSO?**

You add Claude as a custom SAML app. In the Google Admin console:

1. Go to Apps → Web and mobile apps → Add app → Add custom SAML app.
2. Name the app "Claude" and click "Next."
3. Download the IdP (identity provider) metadata XML.
4. Click "Next."

Keep the XML file. You upload it in the WorkOS setup flow, found in your Claude organization's settings, when that flow prompts you for it. These steps require Google Workspace Super Admin access and apply to Claude Team plans, Enterprise plans, and Console organizations with a parent organization.